A parcel-tracking chatbot throws a 400 the moment it escalates to a different Claude model. The engineer suspects the replayed `thinking` blocks and starts deleting history to make the error stop.

Reading the error text comes first. If the target model rejects the request's `thinking` configuration, the Claude API returns a 400 from request validation, and its text names the offending field. That is not a binding failure, which concerns whether a thinking block still matches the conversation recorded in its signature. Deleting blocks would edit the history and lose the reasoning permanently.

The remedy keeps the same `messages` and uses a `thinking` setting and message shapes that each model in the route accepts. The only permitted change to `messages` is leaving out `role: "system"` messages for a model that doesn't accept them, such as Claude Sonnet 5.